# How to set up Slack and Microsoft 365 in Claude Desktop on 3P with the Anthropic connections in mind

Slack and the remote Microsoft 365 connector are optional features of Claude Desktop on third-party (3P), and each involves Anthropic in a different way. These steps show what to check for each one.

**1. Decide which Slack app users sign in through.** When users sign in through Anthropic's Slack app, Slack tells Anthropic each time a user's sign-in is revoked or a workspace removes the app. That notice identifies both the workspace and the user. Slack's own plugin for Claude signs users in through Anthropic's app as well.

**2. To avoid the notices, supply your own app first.** Put the client ID of your organization's Slack app in the connector's entry, and do it before anyone signs in.

**3. Trace the Slack data path.** The choice of app doesn't alter the network route: in both cases the device's connection to Slack doesn't pass through Anthropic. The messages are a separate matter. Any Slack message that Claude reads or writes joins the conversation, and the conversation goes to your inference provider.

**4. Find the host for the remote Microsoft 365 connector.** With this connector, the app connects to a connector service hosted by Anthropic. The host is the one in the `url` of the connector's entry, and the setup steps use `microsoft365.mcp.claude.com`. Turning the connector on adds that host to the device's connections to Anthropic.